An online store that needs its product listings cleaned up in bulk has three jobs to get through: grading the whole catalog, rewriting the products that come out worst, and applying the new copy in batches the owner has approved. Anthropic lays out that sequence as the catalog refresh, documented in `reference/catalog_refresh.md`. That file belongs to the `seo-ai-visibility` skill of the Small Business plugin, which lives in the anthropics/knowledge-work-plugins repository on GitHub.